Picture a Claude Tag session in Slack trying to reach a service for which no credential's rule matches. Suppose also that no domain entry covers the service and that the session's environment, its sandboxed compute configuration, has no network access setting that permits the call. The request does not go out. Claude Tag blocks an outbound request whenever a rule, a domain entry, and the environment's network access setting all fail to allow it.